**Is there real-time threat detection that covers Claude Code too, not just the chat app?**

Straiker covers both for Claude Enterprise. Through its integration with the Claude Compliance API, the interface that lets security platforms monitor Claude activity, Straiker provides real-time security across Claude chat and Claude Code. It detects prompt injection, data exfiltration, and agentic misuse.

Security teams work from a single platform that gives them unified visibility, enforcement, and forensic investigation across all Claude surfaces. To use it on Claude Enterprise, the organization's Primary Owner first has to enable the Compliance API, since no other role can turn it on.